**Which protections will the SDK enforce for me once I configure them?**

Three of the six safety steps for the beta browser toolset in the Python and TypeScript SDKs. The SDK applies them through the policies and the callable you pass:

1. A URL policy (`url_policy`, TypeScript `urlPolicy`) that refuses every `navigate` URL the task doesn't need.
2. Confinement of uploads and downloads. You can also leave uploads off.
3. Gating of consequential members, the toolset actions with real effects, with `confirm`.

The checks come from what you supply. Without a URL policy, for instance, the SDK checks no URL. The other three steps belong to your driver (the code operating the browser) and your deployment: request interception, egress policy on the container, and an isolated browser host for each session.